**My `-replace` plan for a protected Anthropic resource came back clean. Safe to apply?**

No. Terraform doesn't inform the Anthropic provider when it forces a replacement, whether through `-replace`, `replace_triggered_by`, or a tainted resource. The plan can therefore finish without errors, and yet the apply fails as long as `deletion_protection` is on. That argument makes the provider stop with an error instead of destroying or replacing a resource.

The failure can also do damage. Resources that depend on the protected one can be destroyed before the apply stops. Turn protection off first, in a separate apply since the provider reads the setting from state, and then force the replacement.